**24 hours to continue a paused turn**

A job that pauses a long Claude response on Monday morning and returns to it on Wednesday will be holding an expired value. Twenty-four hours is how long the continuation stays usable. Schedule the follow-up request inside that window, and save any incomplete text in case the turn has to continue another way. The value with this 24-hour expiry is the resumption token of Resumable Messages, in beta on the Claude API.